**The `argument-hint` field**

`argument-hint` is a frontmatter field of a Claude Code user-invoked skill, which is a skill run as a slash command. It holds hints for the command's arguments, and those hints are shown to the user. The example-command skill in Anthropic's example-plugin (repository `anthropics/claude-plugins-official`) sets it as follows:

```yaml
argument-hint: <required-arg> [optional-arg]
```

In that value, angle brackets surround the required argument and square brackets surround the optional one.